`always_allow` serves as the default permission policy for custom tools in Claude Managed Agents, meaning tools that your own application executes. Under it, a call is sent to your application marked `allow`. The call arrives as an `agent.custom_tool_use` event; your code reads the event's `evaluated_permission`, runs the tool if the call is allowed, and replies with a `user.custom_tool_result` event. Execution happens on your side, so acting on the permission outcome is your application's job.